**`httpx2.BaseTransport` as the base for custom middleware**

`httpx2.BaseTransport` is the class that a project's custom transport extends when it serves the `anthropic` Python SDK 1.x. The inner transport it delegates to must come from `httpx2` as well:

```python
import httpx2

class TracingTransport(httpx2.BaseTransport):
    def __init__(self):
        self._inner = httpx2.HTTPTransport()
```

`Auth` flows and the annotations on `event_hooks` callables move to `httpx2` too. Converting just the outermost object given to `Anthropic(...)` is not enough, because a wrapper that still delegates to an old `httpx` transport hands the SDK `httpx.Response` objects.